Domain allow and block lists, a content token limit, and a user location are repeated on each request when web search and web fetch run through the Messages API. The Claude Managed Agents beta needs them only once. The fields keep their names, `allowed_domains`, `blocked_domains`, `max_content_tokens` and `user_location`, and they go on the `web_search` and `web_fetch` entries in the agent toolset's array named `configs` (`Configs` in C# and Go).